A hobbyist mathematician guesses at an option name and starts his message with ROUNDS=6, hoping to shorten the run. A friend's problem happens to begin with AB=5. What happens to each?

Both messages hit the same rule in `/math-proof:siege`, a skill in the math-proof plugin for Claude Code. It accepts eight setting names: DIR, ESC_ROUND, WAVE, WAVE_DEEP, MAX_ROUNDS, MIN_ROUNDS, REFINE_STEPS and MAX_COMMIT. Any other leading NAME=value token, with a name of two or more capitals and underscores and a whole-number value, is an error. The skill tells Claude to say in one sentence that NAME is not a setting, list the accepted names, note that if the token is part of the problem the problem can be given as a file path instead, and stop before creating anything. The hobbyist should write MAX_ROUNDS=6; the friend should save the problem to a file.